The `effort` setting on the Claude API interacts with prompt caching in two ways that need not break the cache. Setting it explicitly to the model's default is equivalent to omitting it, so the cache is unaffected. A per-message effort change keeps the cache too, but only where both the model and the `thinking` setting sent in the request accept it. In any other combination the API returns a 400.